One connector entry in Anthropic's Bio-Research plugin is marked "Placeholder — MCP URL not yet configured": Benchling. It is the only server shown for connecting a lab platform, and no alternatives are given beside it. That category, Lab platform, is written as `~~lab platform` in the plugin's files in the anthropics/knowledge-work-plugins repository on GitHub.